The `modernize-review` command of the code-modernization plugin for Claude Code tells Claude to ask about business rules with the AskUserQuestion tool and never in chat text. Each call holds up to four rules, with one question per rule. The rule's id serves as the header. The question contains the rule's title, its plain-English statement, its Given/When/Then in one line, the cited lines in the form `file:line`, and the suspected defect or SME (subject-matter expert) question if the rule has one.